**Comparison: criteria set upfront versus Metaview's learning evaluation system**

Metaview says it helps recruiters work through thousands of resumes each day. In the description of its Code with Claude session, "How Metaview built self-improving prompts for application review," the company contrasts two designs for an evaluation system, meaning a system that assesses job applications. Both columns below reflect Metaview's own account.

| Question | Most evaluation systems, according to Metaview | The system Metaview says it built |
|---|---|---|
| What shapes the evaluation? | Criteria are set upfront. | The system learns from every decision recruiters make. |
| How is change handled? | The system is rebuilt every time preferences change. | The system evolves with the recruiters. |

The two designs differ first in timing. The common design, as Metaview characterizes it, settles its criteria at the start, while Metaview's design learns from each recruiter decision.

They also differ in how they respond to change. Metaview's wording for the common pattern is that most systems "set the criteria upfront and rebuild every time preferences change," so each shift in preferences brings another rebuild. For its own application-review system, Metaview uses the phrase "evolves with them," where "them" refers to the recruiters whose decisions the system learns from.

A recording is offered on the session's page on claude.com.